A clean environment on every run makes each Claude Code run a first session. Claude Code saves the feature flags it fetches from Anthropic on the machine so that later sessions have the features those flags enable. A CI container, or any other environment that starts without the flags an earlier session saved, doesn't have them. As a result, flag-gated features can be missing on every run, not only on the first one after an install or upgrade.